`SELF_HOSTED_AGENT_PROXY_REDACT_HEADERS` and `SELF_HOSTED_AGENT_PROXY_REDACT_QUERY_KEYS` name values that Claude Code's self-hosted Agent Proxy withholds from Anthropic's checks. The first covers headers, and the second covers query parameters on a best-effort basis. For each one named, the checks get `redacted-by-agent-proxy` in place of the real value. Neither variable has a default. Redaction has a side effect: a rule that blocks requests by comparing a redacted value stops matching.